A recipe app's assistant keeps notes on each cook's preferences between sessions. The team is replacing its continuously polling worker with a handler that wakes on notifications, and wants those saved notes to stay available after the switch.

With self-hosted workers in Claude Managed Agents (beta), mounting a session's memory stores requires the work item's per-session secret. A worker that polls with `run()` (`Run()` in Go) already has it, which is why the old setup needed no extra step. A webhook handler claims each item itself, so it has to pass the secret to the item-handling method explicitly.

The Python SDK's `handle_item()` takes it as `work_secret`, TypeScript's `handleItem()` as `workSecret`, and Go's `HandleItem()` as `WorkSecret`. In Python:

```python
await client.beta.environments.work.worker(workdir="/workspace").handle_item(
    work_id=work.id,
    environment_id=environment_id,
    session_id=work.data.id,
    environment_key=environment_key,
    work_secret=work.secret,
)
```